**Q: I've shipped a Zoom Meeting SDK integration before. For the Video SDK I still pass `meetingNumber` and `passWord` when joining, right?**

That does not carry over. According to the `build-zoom-video-sdk-app` skill in the Zoom plugin of Anthropic's knowledge-work-plugins repository, the Zoom Video SDK does not use Meeting IDs, `join_url`, or the Meeting SDK join payload fields `meetingNumber` and `passWord`. A Video SDK client joins a session with a call of this shape:

```javascript
await client.join(topic, signature, userName, password);
```

Here `topic` is the session identifier, any string you choose, and `signature` is a JWT for authorization. The lowercase `password` argument is not the Meeting SDK's `passWord` payload field.